# Side by side: Boto3 and the Anthropic Rust SDK calling Claude on Amazon Bedrock

Both programs below send "Hello, world" to Claude on the `bedrock-runtime` endpoint. They differ in how much the developer assembles.

**Boto3, an AWS SDK for Python.** The model is Claude Opus 5.6, a Covered Model whose data retention requirement must be met before calling it.

```python
import boto3
import json

bedrock = boto3.client(service_name="bedrock-runtime")
body = json.dumps(
    {
        "max_tokens": 256,
        "messages": [{"role": "user", "content": "Hello, world"}],
        "anthropic_version": "bedrock-2023-05-31",
    }
)
response = bedrock.invoke_model(body=body, modelId="global.anthropic.claude-opus-5-6")
response_body = json.loads(response.get("body").read())
print(response_body.get("content"))
```

Serialization is manual in both directions: `json.dumps` produces the body string, and `json.loads` parses what is read from the reply's `body`. Claude's output is under `content`. The API version is a body field that you supply, untouched by the Anthropic SDK's default, whereas the model travels separately in `modelId`.

**Anthropic Rust SDK.** The model is Claude Opus 4.6.

```rust
use anthropic::{
    platforms::bedrock,
    types::messages::{MessageCreateParams, MessageParam},
};

#[tokio::main]
async fn main() -> anthropic::Result<()> {
    let client = bedrock::ClientBuilder::from_env()
        .region("us-west-2")
        .default_header("anthropic-version", "bedrock-2023-05-31")
        .build()?;

    let params = MessageCreateParams::builder()
        .model("global.anthropic.claude-opus-4-6-v1")
        .max_tokens(256)
        .messages([MessageParam::user("Hello, world")])
        .build();
    let message = client.messages().create(params).await?;
    println!("{}", message.text());
    Ok(())
}
```

A typed builder replaces the JSON string, the model is one of the builder's fields, and `message.text()` does the reading. The `default_header` call is mandatory for models numbered 4.6 or lower. `from_env()` relies on the default AWS credential providers, among them `~/.aws/credentials` and the pair `AWS_ACCESS_KEY_ID` and `AWS_SECRET_ACCESS_KEY`.